**Getting a join link for a Zoom registrant**

A `join_url` for a particular person comes back when that person is registered for a meeting through the Zoom REST API. Registration sends the person's `email`, `first_name` and `last_name`. The Zoom plugin's Meeting Automation guide adds extra answers in its example, each one an object with a `title` and a `value` inside `custom_questions`:

```javascript
custom_questions: [
  { title: 'Company', value: registrant.company },
  { title: 'Role', value: registrant.role }
]
```

The call that performs the registration is a `POST` to `https://api.zoom.us/v2/meetings/{meetingId}/registrants`.